Listed calls, meaning the Claude API calls that are restricted from cloud sandboxes with `limited` networking in Claude Managed Agents (beta), return a 400, 403, or 404 error. The failures are not confined to requests that carry an API key. Claude API access tokens and other Claude credentials can also fail on the listed calls.